Months ago, Tomás overrode how a Plugin is installed across his whole engineering consultancy. He now wants the Plugin to follow whatever its marketplace says by default, but he is nervous about wiping the exceptions he set up for the design and finance teams.

In the Claude Enterprise Plugins API, the Remove Plugin Installation Setting endpoint handles this when `target` is the literal `organization`:

```
DELETE /v1/organizations/plugins/{plugin_id}/installation_settings/organization
```

Deleting the organization-wide setting puts the Plugin back on its marketplace's default installation setting. The settings held by RBAC Groups are untouched, so the design and finance exceptions remain. The call applies to organization-owned Plugins and needs an Admin API key with the `write:plugins` scope. If the Plugin already inherits the marketplace default, it holds no `organization` setting, and Tomás gets a 404.